**Timeline of a retail demo run in anthropics/commerce-agents**

This sequence traces what takes effect at each stage of running the retail example from Anthropic's commerce-agents repository.

**Before launch: a vertical is chosen.** The `examples/` directory offers four: `retail/` for ACME, `travel/` for ACME Travel, `telecom/` for ACME Mobile and `entertainment/` for ACME Tickets. The company is fictional. Whichever is picked, the customer-facing shopping agent and the back-office merchant agent run over one catalog.

**At API startup: variables are read.** The shared host module `demo_common/host.py` reads `DEMO_ALLOWED_HOSTS`, a comma-separated list of Host values that the API answers to besides `localhost` and `127.0.0.1`, and it reads `DEMO_LOG_LEVEL`. The retail config, `retail/api/agent_config.py`, reads two settings for the retail analysis delegate. `MERCHANT_ANALYSIS_CODE_EXECUTION` is `0` by default, and a value of `1` mounts the hosted code execution tool in the delegate. `MERCHANT_ANALYSIS_MODEL` chooses the delegate's model, which is the main model when the variable is unset.

**At first contact: sessions open.** A shopper's storefront session begins with `POST /api/session`, naming one of the profiles in `data/users.json`. A merchant session is instead bound to the single merchant that the process serves.

**On each later request: only the id travels.** The session id goes in the `X-Session-Id` header, and the routes work out the principal, the identity behind the request, from that id.

**On each model call: the log grows.** At the default level, `INFO`, the API writes one line per call. If it was started with `DEBUG`, each request and response is logged as well.